**List Bundle Credentials (Claude API, beta)**

List Bundle Credentials is a beta organization endpoint in the Claude Tag part of the Claude API. It lists the credentials that one Claude Tag Bundle holds. The method is GET, and the path names the Bundle by its identifier:

```
GET /v1/organizations/claude_tag/bundles/{bundle_id}/credentials
```

The caller replaces `{bundle_id}` with the Bundle's identifier, a string that starts with `capp_`. The response describes each credential and leaves out its secret.